**Trademark and patent entries compared in portfolio.yaml**

The register template used by the `/ip-legal:portfolio` skill (in the `ip-legal` IP Counsel plugin of Anthropic's claude-for-legal repository) shows two sample assets: a US trademark with the ID `TM-US-001` and a US patent with the ID `PAT-US-001`. Trademarks and patents are two of the five permitted values of `type`; the others are copyright, design and domain.

Both samples record jurisdiction, `mark_or_title`, owner, application and registration numbers, key dates, notes, `outside_counsel`, `business_owner`, and `docket_id`, which is the identifier in the IP management system. They differ in the fields below.

| Field | Trademark | Patent |
|---|---|---|
| `status` | Options listed: pending, registered, lapsed, abandoned, cancelled | Sample value is "granted" |
| `classes` | Nice classes, for example `["9", "42"]` | CPC/IPC classes |
| `use_in_commerce` | Applies, and drives the §8 Declaration of Use analysis | Does not apply |
| `expiration_date` | Not in the sample | 20 years from the earliest non-provisional filing |
| `entity_size` | Not in the sample | large, small or micro, which drives USPTO fees |

For asset types other than trademarks and patents, `classes` is null. The §8 Declaration of Use mentioned in the table is the US trademark filing due between the 5th and 6th anniversary of registration, and `use_in_commerce` is a trademark-only field.

The trademark sample also shows `agent_managed: false`. That flag is set to true when a foreign associate or outside counsel manages the asset.